An access token from `gcloud auth application-default print-access-token` fills the `Authorization` header in the request below, which retrieves one Claude model. The workspace is identified in the URL itself, after `workspaces/`, and the project after `projects/`.

```bash
curl https://claude.googleapis.com/v1/projects/$ANTHROPIC_GOOGLE_CLOUD_PROJECT/locations/global/workspaces/$ANTHROPIC_GOOGLE_CLOUD_WORKSPACE_ID/invoke/v1/models/$MODEL_ID \
    -H 'anthropic-version: 2026-10-21' \
    -H "Authorization: Bearer $(gcloud auth application-default print-access-token)"
```

This is how Get a Model, the Claude Models API's `GET /v1/models/{model_id}`, is called on Google Cloud (Anthropic managed).